**Q: I'd like a script to supply the token for our private plugin marketplace in Claude Desktop on 3P. What should it output, and how does the token get used?**

Put the executable in the `credentialHelper` field of the `allowedPluginMarketplaces` entry and have it print the access token.

```json
{
  "source": "github",
  "repo": "acme/plugins",
  "credentialKind": "credentialHelper",
  "credentialHelper": "/usr/local/bin/marketplace-token"
}
```

The token is sent as the Git password for the user `x-access-token`, a form that GitHub, GitLab and Azure DevOps accept. When `source` is `url`, it goes out as `Authorization: Bearer` instead. Other forms exist for hosts that need a username or custom HTTP headers. If a bootstrap server delivers this value, it may need the user's approval before it applies.